**Where does the checking happen for Claude Platform's Access Transparency log? Is there an endpoint that returns "verified"?**

You run the verification yourself, on your own infrastructure. The transparency log (in beta, read through the Compliance API) is an append-only, signed record of Access Transparency events, and you treat every API response as untrusted until it verifies against two things you hold.

The first is the origin, the fixed string that names your log, which you derive from your organization UUID: `axt.anthropic.com/<your organization UUID>`. The second is the checkpoint you saved on your last run. A checkpoint is a short signed statement that commits to every entry so far through a Merkle tree hash, so the saved one lets you demand proof that earlier entries are unchanged.